**Q: I've been staring at `instanceof` errors that mention Observable in the CopilotKit and Managed Agents finance quickstart. I haven't touched any stream code. What's going on?**

Your dependency tree holds duplicate copies of `rxjs`. In the copilot-kit-ag-ui quickstart (anthropics/claude-quickstarts), the AG-UI client and the CopilotKit runtime pass RxJS observables to each other, and two copies of the library can break `instanceof` checks. AG-UI is the protocol that the demo uses to connect the agent to CopilotKit.

The project guards against this with an `overrides` entry in `package.json` that pins one `rxjs` version, so the whole workspace shares a single copy. The remedy is to reinstall from the workspace root, which is the quickstart directory, so that the pin applies:

```sh
npm install
```